Poor test queries produce poor skill descriptions, which is why Anthropic's skill-creator skill (claude-plugins-official repository on GitHub) insists that the user review the queries before optimization begins. On an HTML review page, the user may rewrite a query, flip whether it should trigger the skill, insert new entries or delete existing ones. The approved set then lands in `~/Downloads/eval_set.json`, and when duplicates like `eval_set (1).json` are present, the newest file is the one Claude should use. The control that produces this download is labeled "Export Eval Set".